Claude Desktop asks to keep a renamed or moved folder connected only when two conditions hold: it can tell that the folder is the same one, and it can show both the new and old locations in full. The prompt is also limited to Macs with macOS 14 or later. When Claude Desktop doesn't ask, Claude can't reach the folder. To use it again, connect it to the cloud session from its new location.